**We're setting up retention and review for Claude Code and Cowork. I assumed Claude sessions in Word and PowerPoint would have to be left out of that. Am I right?**

No, that assumption is mistaken. The local session endpoints of Anthropic's Compliance API are generally available for Claude for Microsoft 365 sessions, which means sessions in Excel, PowerPoint, Word, and Outlook. According to the Claude changelog, this is so "you can build retention and review on them alongside Cowork and Claude Code." Your Word and PowerPoint sessions can therefore be part of the retention and review work that you build for Cowork and Claude Code, and so can sessions in Excel and Outlook.